**Does cancelling a self-hosted worker lose the agent's memory edits?**

Files that the agent changed are still uploaded when a self-hosted Claude Managed Agents worker is cancelled partway through a session, and the store directories get cleaned up as well. What goes missing is the final sync. An uninterrupted ending includes that sync, followed by a flush of pending uploads lasting at most 30 s and then directory removal. Cancellation differs from a kill, after which no teardown runs. All of this is the behavior of `EnvironmentWorker` in the Python, TypeScript and Go SDKs.